**Q: Before I approve moving a pipeline from `high` to `xhigh` on Claude Sonnet 5.5, what actually changes?**

At `xhigh` and `max` effort, expect three differences from Claude Sonnet 5.5:

* Thinking and replies get much longer.
* The `between_tools` thinking setting isn't accepted, so up-front thinking can't be turned off.
* After completing a task, the model can start its own rounds of review and verification, sometimes with subagents if your harness provides them, and it can fix related problems that it noticed along the way.

The extra review takes more time and tokens. Approve the move only if you've measured a quality gain on that pipeline's work. Routine jobs belong at `high` or below, where self-started review is rare.